"Our workload names all start with `spiffe://prod.example.com`, but the marketing site already occupies that hostname. Where can the signing keys go?" The question comes from an engineer at a pet-adoption platform whose listing writer will call the Claude API using identities from SPIRE, the open-source SPIFFE implementation.

The keys can live on another host. In Workload Identity Federation with Anthropic, the SPIFFE trust domain and the issuer URL are independent values with separate jobs. The trust domain, here `spiffe://prod.example.com`, scopes the `sub` claim of each JWT-SVID (the signed token whose subject is the workload's SPIFFE ID). The issuer URL, such as `https://oidc-discovery.prod.example.com`, is the place Anthropic fetches signing keys from. No shared hostname is required, so the engineer keeps the trust domain, runs the OIDC Discovery Provider on its own host, and sets `jwt_issuer` to that host's public URL.